**Limits of `"drop_block"`**

`"drop_block"`, a value of the Claude API beta setting `thinking.block_binding.prefix_mismatch_behavior`, drops invalid thinking blocks on preserved-thinking models such as `claude-opus-5-6`. It has two limits. The thinking stays in your stored history, so remove it by hand after you've taken out a secret, personal data, or injected text. The setting also needs thinking `type` `"adaptive"`, so when thinking is off (`"disabled"` or `"between_tools"`), using it would turn thinking on and add output tokens. Manual removal fits that case too, and any case where you can't send the setting.